Pre-configured plugins are what Anthropic's legal adoption roadmap recommends for champions, the people leading a Claude pilot, so that they get value in the first session. The roadmap reasons that a lawyer who opens Claude Cowork, Anthropic's desktop application, and does not know what to do or what the desired outcome is will be unlikely to open it again. A lawyer who opens it, types `/nda-triage` and gets a clean redline in ninety seconds is more likely to return.